# Mounting a GitHub repository in a Claude Managed Agents session

In Claude Managed Agents, a session runs an agent inside a container, and the `resources` array passed to `sessions.create()` lists what gets attached to that container. An entry whose type is `github_repository` makes the platform clone a GitHub repository into the container while the session initializes. The clone finishes before the agent starts executing, so the code is already on disk for the agent's first action. From there the agent works with ordinary `git` commands through its `bash` tool, and it can read files, edit them, commit and push.

## Fields

| Field | Required | Meaning |
|---|---|---|
| `type` | Yes | Always `"github_repository"` |
| `url` | Yes | URL of the GitHub repository |
| `authorization_token` | Yes | GitHub Personal Access Token with access to the repository; API responses never echo it |
| `mount_path` | No | Clone location; defaults to `/workspace/<repo-name>` |
| `checkout` | No | Branch or commit to check out; defaults to the repository's default branch |

The `checkout` field has two shapes. A branch is written `{type: "branch", name: "..."}`, and a specific commit is written `{type: "commit", sha: "..."}`.

A minimal entry in TypeScript therefore carries just the three required fields:

```ts
resources: [
  {
    type: 'github_repository',
    url: 'https://github.com/owner/repo',
    authorization_token: process.env.GITHUB_TOKEN,
  },
]
```

With both optional fields omitted, this repository is cloned to `/workspace/repo` with its default branch checked out. The platform also caches repositories, so a later session that mounts the same one starts faster.